CodeRabbit, a Claude-powered code review platform in the Claude Marketplace, gives engineering teams three aids for understanding changes that AI agents have generated. These are semantic diffs, logic diagrams and visual walkthroughs. According to the CodeRabbit listing, their purpose is to let a team comprehend what AI shipped.